Calls to a Model Context Protocol (MCP) Resource Server in an enterprise-managed setup carry an MCP access token. The MCP Authorization Server issues that token after validating an ID-JAG (Identity Assertion JWT Authorization Grant) that the client included in a token request. The ID-JAG itself comes from the enterprise identity provider, which evaluates policy and then issues it in exchange for the ID Token the client stored at login. This chain of exchanges is the post-login part of MCP's Enterprise-Managed Authorization extension.